# Questions and Answers for Teams Building a Zoom Video SDK Client on Linux

These answers reflect the Video SDK Linux guide in the partner-built Zoom plugin, kept in the anthropics/knowledge-work-plugins repository. The Zoom Video SDK for Linux is a C++ library, and Qt and GTK are the two GUI frameworks that the guide compares for it.

**When does the guide recommend GTK?**
GTK is its choice for a native Linux look, a lightweight app and GNOME integration.

**When does it recommend Qt?**
Qt is its choice for cross-platform apps, modern C++ features and better tooling.

**How large is the performance gap?**
The guide rates Qt as "slightly better" and GTK as "good". On modern C++, it gives Qt better support and GTK good support.

**Is one framework easier to learn?**
The guide gives both a moderate learning curve.

**Which error codes relate to the token?**
Code 1002 (Auth_Empty_Token) means that no token was provided, 1003 (Auth_Wrong_Token) means that the token is invalid, and 1004 (Auth_Expired_Token) means that it has expired. Code 1001 (Auth_Error) reports that authentication failed.

**Which codes relate to joining a session?**
A failed join is 3001 (Session_Join_Failed). A session that requires a password gives 3008 (Session_Need_Password), and an incorrect password gives 3009 (Session_Password_Wrong).

**What does a successful operation report?**
It reports code 0, which is named Success.